**Writing a shell script that tails a Managed Agents session with live previews. Any escaping gotchas in the URL?**

One: the square brackets. Live previews (incremental agent text on a Claude Managed Agents stream, in beta) are turned on with a query parameter named `event_deltas[]`, and in a shell a bare `[]` is a glob pattern.

You have two fixes. Either put the URL in quotes, or percent-encode the brackets as `%5B%5D`. With the session ID in `$SESSION_ID`:

```bash
# Option 1: quote the URL
url="/v1/sessions/$SESSION_ID/events/stream?event_deltas[]=agent.message"

# Option 2: percent-encode the brackets
url=/v1/sessions/$SESSION_ID/events/stream?event_deltas%5B%5D=agent.message
```

With the first form, keep quoting the value (`"$url"`) wherever the script passes it to a command.